Marisol keeps the books for a small crypto company. Every month her team sorts token transfers, staking payouts and other on-chain activity into ledger accounts by hand, and she wants that sorting done by rules instead.

The TRES Finance plugin for Claude Code includes a skill for this job, `tres-erp-rule-suggestions`. The plugin lives in the anthropics/claude-plugins-community repository, and the skill file is at `tres-finance-plugin/skills/tres-erp-rule-suggestions/SKILL.md`. The skill guides a user through creating ERP accounting rules for a crypto organization on the Tres Finance platform. Its stated aim is to map every transaction type to the correct entries in the chart of accounts, the organization's list of ledger accounts, and it does so with a layered rule engine. In Marisol's case, Claude would act as an ERP rule mapping assistant and walk her through building those mappings for her organization.